**I added `cache_control` to the last block of an assistant message, which happened to be a thinking block, and Claude's API answered with a 400. Why?**

That request likely hit a rule directly: `cache_control` on a thinking block is a 400 error on the Claude API. If that assistant message also closed the request, there was a second problem, because a request that ends with a thinking block is rejected with a 400 too.

Two more cases give the same status. One is placing a thinking block inside a `user` message. The other is tampering with a run of consecutive thinking blocks by editing it, reordering it or dropping part of it. Return the response's `content` unchanged as one assistant message, and keep `cache_control` off thinking blocks.